`AnthropicFullAccess`, `AnthropicReadOnlyAccess`, `AnthropicInferenceAccess`, `AnthropicLimitedAccess`, and `AnthropicSelfHostedEnvironmentAccess` are the five managed IAM (Identity and Access Management) policies that AWS provides for Claude Platform on AWS. That offering is the Anthropic-operated Claude platform reached through an AWS account, with access controlled by IAM. Together the five policies serve the common access patterns.